A florist's delivery service gets Claude's ticket classifications back as one piece of text, and its developer has been splitting on line breaks to find the category. There is a cleaner way when the prompt tells Claude to wrap each part in its own XML tags: a one-sentence summary in `<summary>` and the label in `<intent>`. A regular expression can then pull out each part separately.

In Python, with the Claude API response text stored in `summary_and_intent`:

```python
import re

summary_match = re.search(
    r"<summary>(.*?)</summary>", summary_and_intent, re.DOTALL
)
summary = summary_match.group(1).strip() if summary_match else ""

intent_match = re.search(r"<intent>(.*?)</intent>", summary_and_intent, re.DOTALL)
intent = intent_match.group(1).strip() if intent_match else ""
```

`group(1)` is the content between the tags, and `strip()` trims surrounding whitespace. If a tag is absent, that value becomes an empty string. The router can then use the intent alone to decide who gets the ticket.